**I'm new to the Claude API and want to print all the available models from Rust. I assumed `list()` hands back the whole set in one go. Is that right?**

Not quite. List methods in the Anthropic Rust SDK, which is in beta, return a single page of results at a time. To read every item, chain `auto_pager()` onto the list call. You then pull items one by one with `try_next()`, and the SDK requests further pages whenever it needs them.

```rust
let mut models = client.models().list(ModelListParams::new()).auto_pager();
while let Some(model) = models.try_next().await? {
    println!("{}", model.id);
}
```

The loop body receives individual models, not pages, so you write no page-fetching logic yourself.